**Telling apart the errors from Delete Spend Limit in the Claude API**

*Two different 403s seem possible when deleting a spend limit. Where do I look to know which one I got?*

Read `error.details.error_code` in the response body. The Claude API's beta Delete Spend Limit endpoint, `DELETE /v1/organizations/spend_limits/{spend_limit_id}`, puts its endpoint-specific codes in that field. It has two of them, `sandbox_egress_restricted` and `spend_limits_admin_api_writes_not_enabled`, and both arrive with HTTP status 403, so the status alone won't separate them.

Your handler should also expect other failures. Like any method in the Claude API, this endpoint can return the API's general HTTP errors in addition to those two codes.